To find out how an Anthropic OpenTelemetry destination handles traces from Terraform, four values matter: what the spans contain, whether traces are delivered at all, where they are posted, and how many bytes of content a span may carry. The Anthropic Terraform provider, which is in public beta, exposes them as two Strings (`content_mode` and `endpoint_url`), one Boolean (`enabled`) and one Number (`max_content_bytes`). All four sit in the read-only `traces` block of the data source named `anthropic_beta_telemetry_destination`.